A sailing club's booking assistant gives Claude a Java class as a tool through `addTool(Class<T>)` on the beta `MessageCreateParams` builder. The schema derived from the class is bare, and the developer is considering writing the JSON by hand.

The Anthropic Java SDK reads five annotations that add information to a tool's generated JSON schema:

* `@JsonClassDescription` describes when and how to use the tool.
* `@JsonTypeName` replaces the default name, the class's simple name in snake case.
* `@JsonPropertyDescription` describes one parameter in detail.
* `@JsonIgnore` leaves a `public` field or getter method out.
* `@JsonProperty` brings a non-`public` field or getter method in.

```java
@JsonTypeName("reserve_dinghy")
@JsonClassDescription("Reserve a club dinghy when a member asks to sail")
static class BoatBooking {

    @JsonPropertyDescription("The day of the booking, e.g. Saturday")
    public String day;

    @JsonProperty
    String boatClass;

    @JsonIgnore
    public String internalNote;
}
```